**Which kinds of documents will Claude take as an upload? I have a spreadsheet and an ebook.**

Both can work, with one condition on the spreadsheet. Claude accepts ten document types for upload: PDF, DOCX, CSV, TXT, HTML, ODT, RTF, EPUB, JSON and XLSX. An ebook saved as EPUB is covered. A spreadsheet in CSV format is also on the list with no extra requirement. XLSX is the exception: you can upload XLSX files only when code execution and file creation is enabled in your account. If your spreadsheet is an XLSX workbook, turn that capability on before you attach it.